**Claude saved a file in one API call. How do I get the next call to see it? I'm using the Python SDK.**

Pass the first response's container ID as the top-level `container` parameter of your next Messages API request. The container is the sandbox where Claude's code execution tool runs, and reusing it keeps the files created earlier.

```python
client = anthropic.Anthropic()
tools = [{"type": "code_execution_20250825", "name": "code_execution"}]

response1 = client.messages.create(
    model="claude-opus-5-6",
    max_tokens=4096,
    messages=[{"role": "user", "content": "Write a file with a random number and save it to '/tmp/number.txt'"}],
    tools=tools,
)

response2 = client.messages.create(
    container=response1.container.id,
    model="claude-opus-5-6",
    max_tokens=4096,
    messages=[{"role": "user", "content": "Read the number from '/tmp/number.txt' and calculate its square"}],
    tools=tools,
)
```

Here the second call's `messages` hold only the new user message, yet `/tmp/number.txt` is still readable because both requests share a container. Containers expire 30 days after creation and can't be reused after that.